**Federated connections in Claude Tag: where they work**

Federated connections in Claude Tag, of which an AWS role connection is one type, function only in agent sessions. A Slack channel is an example of an agent session, and the agent is Claude's identity in that channel. Personal sessions are excluded. A personal session, for instance a direct message with `@Claude`, runs under a person's own account, so Claude can't use a connected AWS role there.